**Q: If I tag @Claude in our project channel, I assume that's my own session and my teammates get separate ones. So when I go on vacation, someone has to start over, right?**

No, a channel shares one Claude. With Claude Tag in Slack (in beta on Team and Enterprise plans), tagging @Claude in a channel starts work that everyone in that channel can see, and the whole exchange stays visible while Claude goes through the task.

Because every channel member is working with the same Claude, any teammate can steer the work or pick it up where it left off. Your colleague can continue in your absence without restarting. When you want a private conversation, send @Claude a direct message in Slack instead.